**Predefined agents carry their own configuration**

Predefined agents are the kind to choose in Claude Managed Agents (beta) when a participant in a multiagent session needs a setup of its own. You create one beforehand and list it in the `multiagent` block, and it runs with its own model, system prompt, tools, MCP servers and skills. The other kind, the inline agent, is never saved. It takes its model, tools, MCP servers and skills from the agent that the session runs. These options come with the `multiagent_20261001` type, which is absent from Amazon Bedrock.